Feedback on Claude's responses can flow from the Claude tab of Claude Desktop on 3P (third-party deployments) to your own collector. There it shows up as `custom3p_reply_rated` events, which identify the user the same way other events do. Any text entered with a rating is always included, and the content categories in `otlpContentCapture` have no effect on it. The boolean that enables this, from version 20.10192.0, is `rateChatsEnabled`, labeled "Rate chats".